**Q: I figured Claude Code's sandbox mode would still let Claude write new files into `.claude/skills`, since that's inside the project. Am I wrong?**

As of Claude Code 2.1.38, you are: that release blocked writes to the `.claude/skills` directory in sandbox mode. The block as announced applies specifically to sandbox mode. Version 2.1.38 listed one other change, also about security. It improved heredoc delimiter parsing to prevent command smuggling. A heredoc is the shell construct that feeds a block of inline text to a command until a chosen delimiter word appears.